`events.send`, in full `client.beta.sessions.events.send(session.id, { events: [...] })`, is the single TypeScript SDK method for both ways of giving work to a Claude Managed Agents (beta) session. Its first argument is the session ID. Its second is an object with an `events` array, and the `type` of the entry in that array decides what happens: `user.message` carries a message, while `user.define_outcome` sets a deliverable graded against a rubric. A kickoff uses one of those two types, never both.

```typescript
await client.beta.sessions.events.send(session.id, {
  events: [
    { type: "user.message", content: [{ type: "text", text: "Review the auth module" }] },
  ],
});
```